# Code review: a Windows guard hook for Claude Code

This `PreToolUse` command hook should run `guard.exe` before tool calls on a Windows machine without Git Bash:

```json
{
  "type": "command",
  "command": "\"C:\\Tools\\guard.exe\""
}
```

It fails with `PowerShell started no program`, because PowerShell prints a `command` made only of quoted strings.

**Requested change.** The path names one `.exe` and has no `$`, so drop the inner quotes and use exec form, in which Claude Code starts the program with no shell:

```json
{
  "type": "command",
  "command": "C:\\Tools\\guard.exe",
  "args": [],
  "onFailure": "block"
}
```

The empty `args` array fits a program that takes no arguments. Keep `"onFailure": "block"` (v2.1.295 or later), since without it the call can go ahead when the program fails, is missing, or times out.

**If the guard becomes a project script.** A `.ps1`, `.cmd`, or `.bat` file, or a `.exe` whose path has a variable, needs the PowerShell shell and the `&` operator before the quoted path:

```json
{
  "type": "command",
  "shell": "powershell",
  "command": "& \"$env:CLAUDE_PROJECT_DIR\\.claude\\hooks\\guard.ps1\"",
  "onFailure": "block"
}
```

Environment variables take the `$env:CLAUDE_PROJECT_DIR` form, while `$HOME` is left unchanged.

**How the guard rejects.** Exiting 2 from `PreToolUse` blocks the tool call. The same code blocks the prompt on `UserPromptSubmit`, the expansion on `UserPromptExpansion`, compaction on `PreCompact`, and the model switch on `PreModelSwitch`, where the user also sees stderr. On `PreSkillShellCommand` the command is blocked and the skill loads without its output.